**`role: "system"` messages as carriers for new tools (Claude Messages API, beta)**

A `role: "system"` message appended to `messages` can hold more than instructions. When the request sends the `inline-tools-2026-09-15` beta header, its `content` may include a `tool_addition` block containing a tool's entire definition, passed by value. The tool is offered from that position onward, and the top-level `tools` array isn't edited. This serves agents that learn mid-conversation about a tool that was unknown at the start. The header is accepted on the Claude API, Claude Platform on AWS, Claude Models on Google Cloud (Anthropic managed) and Microsoft Foundry.